In September 2026 the Anthropic CLI (`ant`) updated its coverage of the web fetch tool twice within five days. On 2026-09-10, release 1.32.0 introduced a new tool error code, which is spelled `content_too_large`. On 2026-09-15, release 1.33.0 followed with another addition to the same tool, under the name `url_sources`.